**Refusing a skill's inline shell commands in Claude Code**

To block the shell commands written inline in a skill or command as it loads, Claude Code offers a dedicated hook event from version 2.1.332 onward, named `PreSkillShellCommand`. Anyone whose settings file is also read by earlier releases should know the side effect: versions 2.1.331 and below open a dialog at start when the settings file mentions this event.